`onboard.py`, the main orchestrator of the m5-onboard skill in Anthropic's cwc-makers plugin, runs a preflight check at startup. If `esptool` is missing, or `pyserial` in the rare case that `scripts/vendor/` has been pruned, it lists what is needed and asks whether to install now. On `Y` or Enter it runs this in the current interpreter and then verifies:

```bash
python -m pip install --user <missing>
```

Inside a venv the `--user` flag is dropped. Non-interactive callers, such as piped stdin or CI, get a manual-install hint instead of a prompt.